**Spent an hour decoding my identity provider's JWT because the Claude API answers 403 under Workload Identity Federation. Every claim checks out. What did I miss?**

You were probably inspecting the wrong layer. Workload Identity Federation (WIF) trades your identity provider's JWT for a short-lived Anthropic token at `POST /v1/oauth/token`, and a problem with the JWT's claims would have stopped that exchange with a `401`. If the exchange succeeded and a later Claude API request returns `403`, the minted token's scope doesn't grant access to the endpoint you called. Open the federation rule that matched, read its `oauth_scope`, and compare it with the OAuth scopes that the endpoint needs. The `scope` field in the token exchange response also shows what the rule granted.